Step 3, called Recommendations, closes the classification walk-through of the `/ai-inventory` skill in the ai-governance-legal plugin, which tracks AI systems under the EU AI Act. It tells Claude to offer three next steps. The first is walking through the system's obligations in conversation, not deriving them from a table. The second is running `/ai-governance-legal:aia-generation` to produce a full impact assessment. The third is setting a next review date, which Claude adds to the inventory.